A Claude Code hook is a custom shell command, created by the user, that executes automatically when a targeted event occurs in a Claude Code session. Two such events are Claude being about to write a file and the user submitting a prompt. Anthropic describes a wide range of jobs for hooks, among them intercepting actions before they execute, injecting context for the agent, automating approvals, and blocking operations before they happen.